**How failed rows are marked after a plant data join**

A plant joining records from several systems needs to see which rows cannot be trusted, without having them quietly repaired. Anthropic's Claude for Manufacturing plugin handles this by testing each joined row in code and recording any failure by name. Several failures can land on the same row. Every failure type gets a count in the figures block plus sample rows in the report, no silent correction is made, and none counts as a mismatch class. The field holding these names is `integrity_flags`, filled by the integrity checks of the data-consolidate skill.